**Seeing every change to an agent's saved notes**

Priya runs a travel-booking agent on Amazon Bedrock. Its saved notes about seating preferences look different from last week, and she has been copying them into a spreadsheet every night to spot changes.

Managed Agents memory stores already have a version history. Each memory version records one change to a memory, and the beta List Memory Versions endpoint lists them. The request is `GET /anthropic/v1/memory_stores/{memory_store_id}/memory_versions`. The only path parameter is `memory_store_id`, the `memstore_...` ID of the store whose history Priya wants to read. She signs the request with her AWS credentials:

```bash
curl https://bedrock.$AWS_REGION.amazonaws.com/anthropic/v1/memory_stores/$MEMORY_STORE_ID/memory_versions \
    -H 'anthropic-version: 2026-10-21' \
    -H 'anthropic-beta: managed-agents-2026-04-01' \
    --aws-sigv4 "aws:amz:$AWS_REGION:bedrock" \
    --user "$AWS_ACCESS_KEY_ID:$AWS_SECRET_ACCESS_KEY" \
    -H "x-amz-security-token: $AWS_SESSION_TOKEN"
```